# Raw video and audio objects in the Zoom Meeting SDK for Windows

The Zoom plugin, a partner-built Claude plugin in Anthropic's knowledge-work-plugins repository, includes a Windows reference for the Zoom Meeting SDK. It documents two types that carry raw meeting media: `YUVRawDataI420` for video and `AudioRawData` for audio.

## Video

Raw video uses the YUV420 (I420) planar format, in which the Y, U and V data sit in three separate planes. The Y plane holds `width * height` bytes. The U plane and the V plane each hold `(width/2) * (height/2)` bytes, so the total is `width * height * 1.5` bytes.

The methods of `YUVRawDataI420` follow this layout. `GetYBuffer()`, `GetUBuffer()` and `GetVBuffer()` each return a `char*` to one plane. `GetStreamWidth()` and `GetStreamHeight()` give the dimensions as `uint32_t`, and `GetBufferLen()` gives the total buffer length, also as `uint32_t`. `GetRotation()` reports the rotation angle as an `int`.

## Audio

`AudioRawData` has a single buffer, which `GetBuffer()` returns as a `char*`. Three further methods describe it, and all three return `uint32_t`: `GetBufferLen()` for the length in bytes, `GetSampleRate()` for the sample rate in Hz, and `GetChannelNum()` for the number of channels.

## Permission

When raw recording cannot start, the reference attributes the failure to missing recording permission and lists four remedies. An app can wait for the host to grant permission, ask for it with `RequestLocalRecordingPrivilege()`, join as host using `onBehalfToken`, or supply an app privilege token in the JoinParam:

```cpp
params.app_privilege_token = recording_token.c_str();
```